**Briefing: questions and answers on Lawve AI**

*Who is the Lawve AI plugin meant for?*
Its Claude marketplace listing speaks to three groups: those at a law firm, those working in-house, and those building legal tech. The stated aim for each group is the same, which is to bring expert guidance into their workflow.

*Where does that guidance come from?*
It comes from the plugin's library of legal AI skills, where a skill is an entry devoted to a specific legal workflow. The listing says that practicing lawyers, in-house counsel and legal technologists write these skills. That description of the authors is the listing's own claim.

*What does a user do with the plugin?*
There are two activities. The first is searching the catalog, which happens from inside Claude, to locate the skill that suits a given task. The second is previewing that skill's practitioner-authored instructions. An in-house lawyer working on a contract review, for instance, could search for a matching skill and then preview its instructions.

*Which tools does Lawve AI provide?*
The plugin lists exactly two tools. One is `lawvable_search_skills` and the other is `lawvable_get_skill_manifest`.